"Unable to determine your organization for Remote Control eligibility" is a Claude Code error that points to your cached account information, which is stale or incomplete. It can block Remote Control, the feature for continuing a local session from claude.ai/code or the Claude mobile app. Refresh the cached information by running this in your shell:

```bash
claude auth login
```